"Which do we fix first?" asks the lead of a team whose spreadsheet-analysis agent on Claude Sonnet 5.5 keeps invalidating its earlier reasoning. They found three habits: a request counter in the system prompt, a tool set that grows when a plugin connects, and a per-turn reminder that is injected and later stripped.

All three break preserved thinking, where the Claude API checks each replayed `thinking` block against the `system` prompt, `tools` and earlier messages that produced it. The ranking uses two keys: severity tier first, then the reasoning each cause loses within a tier.

The counter is Tier 1 (accidental), so it ranks apart from the others. The plugin tools and the reminder are both Tier 2 (fixable), so reasoning lost orders them. Measure per conversation, since one stale block fails again on every later request and per-request counts overstate damage.